At the start of the morning, the first person to open an internal help desk built on the Claude API sends a request after hours without traffic, and that person sits through the wait. A scheduled report that runs unattended after the same pause has no one waiting. Only the first case justifies preparing the prompt cache ahead of the request, a technique called pre-warming. Since it is billed, its price is weighed together with the seconds gained.